**Routing PayPal developer questions in Claude**

Questions from PayPal developers span many subjects. Some concern payments, checkout, subscriptions, invoices, disputes or webhooks. Others involve Venmo, BNPL (buy now, pay later), or the SDK in v5 and v6, and still others involve Fastlane, Braintree Fastlane, `braintree-web` or accelerated guest checkout. The PayPal plugin for Claude lists every one of these topics under a skill that routes such questions, and that skill is called `paypal-routing`.